Creating a session with a writable memory store attached takes three IDs and a first message. In Anthropic's claude-quickstarts docker-memory demo, any terminal or machine holding the same `claude-lock.json` can look the IDs up, for example with `jq -r '.resources["./agents/memory-demo.md"].id' claude-lock.json` for the agent. The store is attached through `--resource` with `access: read_write`, and the opening message is an `--initial-event` of type `user.message`. All of these go to `ant beta:sessions create`:

```sh
ant beta:sessions create --agent "$agent" --environment-id "$environment" \
  --resource "{type: memory_store, memory_store_id: $store, access: read_write}" \
  --initial-event "{type: user.message, content: [{type: text, text: 'Remember that I indent with tabs, 3 wide.'}]}"
```